After an agent's work winds down and its Claude Managed Agents (beta) session goes idle, fetch the session to learn the latest totals for that work. The response tells you how many tokens were used, what server tool requests were counted, how long the session was active, and the list cost tracked so far. All of these are cumulative and live in `usage`, which C# and Go code reads as `Usage`.